Amara manages facilities for an architecture firm. She pictures staff typing a short command in Zoom chat to report a broken projector, filling in a small form, and pressing a button to submit it. Her developer asks which of Zoom's two chat APIs to build on.

For this design the answer is the Chatbot API. The `build-zoom-team-chat-app` skill in the Zoom plugin for Claude recommends it for four use cases:

- building an interactive chatbot
- responding to slash commands
- creating messages with buttons or forms
- handling user interactions

Amara's idea touches all four. Her developer should use the `client_credentials` grant and send messages with `POST https://api.zoom.us/v2/im/chat/messages`, and they will appear as sent by the bot. The skill recommends the other option, the Team Chat API, for script or CI/CD notifications and for automating messages as a user.